**Change request: upgrade self-hosted Claude Managed Agents to 0.20.0 (Kubernetes)**

**Scope.** This request covers the work that follows the shutdown of the dispatcher (the component that manages sandboxes), the sandbox pods and the servers. The server is unavailable for the maintenance window.

**Plan.** The work has three stages: an encrypted database backup, the start of the new release, and a check with a test session. Starting the release migrates the database and then starts the server. If the backup command reports any error, the change does not advance until a clean backup exists.

**Known history.** The encryption key was rotated last year because it might have leaked. The signing key is therefore replaced during this change, after the backup and before the new release starts.

**Precondition for the migration.** `pg_stat_activity` must show no long-running query and no long-running transaction before the server chart is upgraded, since either can block the migration.

**Sandbox step.** Only when the server chart upgrade has succeeded is the sandbox chart upgraded, which starts the dispatcher again. The command is repeated per environment, each time with that environment's Helm release name, namespace and sandbox values file:

```bash
helm upgrade cma kubernetes/chart --namespace cma -f cma-values.yaml --wait
```

The approver should confirm the cluster type. On GKE 1.36.3-gke.1767000 or later with sandboxes on the `v1alpha1` API, separate steps for the GKE version replace this command.

**Acceptance test.** Start a session and ask the agent to run a command. If it runs, clients resume sending messages and deferred items, such as replacing exposed secrets, are completed.

**Backout.** If the release doesn't start or the command doesn't run, troubleshoot. Roll back if the cause can't be fixed. A rollback might require restoring the backup, which loses everything written after it was taken.